Claude Managed Agents reaches beyond the Claude API. The agent harness is also available on Amazon Bedrock, on Claude Platform on AWS, and on Claude Models on Google Cloud (Anthropic managed), with beta status on all four. One caution applies to the three cloud platforms: some features and session behavior there differ from the Claude API.